Among its topics, "How to control costs and show ROI for Claude Code on Google Cloud" includes measuring AI adoption across an organization. This on-demand webinar on claude.com names several things that the measurement takes in: active developers, session counts, and how teams are using skills and plugins. Adoption is one of four learning topics that the webinar lists, next to showing return on investment, controlling costs, and keeping cost and access data accurate.